**Gating on two Agent parameters in Claude Code**

Gating Agent calls on `isolation` as well as `model` means writing two separate rules instead of combining them, since one rule covers one parameter. Whatever parameter is chosen has to sit directly in the tool's input rather than inside an array or object, and for built-in tools only Boolean, number, and string values can be matched. These limits belong to Claude Code's `Tool(param:value)` deny and ask rules.

```json
{
  "permissions": {
    "deny": ["Agent(model:opus)", "Agent(isolation:worktree)"]
  }
}
```